**Putting a colleague into one specific workspace**

*Someone is already in our Anthropic organization, and I want to give them a place in one workspace from a script. Do I do that on the user record?*

Workspace membership has its own resource, nested under the workspace. In Claude's Admin API the path is `/v1/organizations/workspaces/{id}/members`, where `{id}` is the workspace's ID. The Python SDK mirrors the nesting with `client.beta.organization.workspaces.members`, whose methods are `add`, `list`, `update` and `remove`. You want `add`.

The `ant` CLI chains the names with colons:

```bash
ant beta:organization:workspaces:members add
ant beta:organization:workspaces:members list
ant beta:organization:workspaces:members update
ant beta:organization:workspaces:members remove
```

Those lines show the command names only, without arguments. Organization-level membership is a different resource, `/v1/organizations/users` (`client.beta.organization.users`), with `list`, `update` and `remove`.